Asking Claude in natural language for insights about a Gainsight Customer Community is the job of the Gainsight Community MCP, which links the community to Claude. Anyone looking for it in the Claude marketplace on claude.com will find it among the plugins, where the listing carries the title Gainsight (Customer Communities) and an "Add to Claude" link.